**A teammate enabled an MCP connector on a scheduled task, but it's missing when the run starts in our shared Claude Code cloud environment. Why?**

Check the shared environment's network access, including its history. If it is set to **None**, or was ever saved at **Limited** with the **Allow package managers** checkbox cleared, sessions can start without the connectors whose hosts aren't listed.

An Owner fixes this from the **Cloud environments** page in admin settings, where shared environments are edited:

1. Select **Limited** network access.
2. Add the host from the connector's server URL to the **Allowed domains** field.

The same fix keeps a connector that a member enables on a session. Sessions that start afterward get the connector.